Twelve architects at one studio use a floor-plan annotation tool, and each has had a separate record on Claude Platform since signing up. The studio's finance lead now wants the firm's own Claude account to pay for everyone. The developer's first idea is to send her through approval twelve times, once per architect.

That plan can't work. The feature involved is Linked billing, in beta on the Claude API: a customer approves your OAuth app once, which connects their Claude organization to one of your user profiles. Each organization can be linked by only one profile.

Anthropic's recommendation for this case is to create one additional user profile that represents the studio's organization and link that profile. The person who approves needs the Admin or Billing role in the studio's Claude organization. Because this is a beta, endpoints, parameters and behavior can change.